`clear_at` sets how long the model keeps receiving the text of a `role: "system"` message in the Claude Messages API. A message "renders" when the model receives its text.

- `"never"` is the default. The message renders at its position on every request that includes it.
- `"next_user_message"` scopes the message to the current turn. It renders only while no `role: "user"` message comes after it in `messages`.

Turn scoping is in beta and needs the `mid-conversation-system-clear-at-2026-08-21` header.

```json
{
  "role": "system",
  "clear_at": "next_user_message",
  "content": "The shell exited with status 137."
}
```